**Looking for the collector address in the local settings copy**

Beatriz, a DevOps engineer, is debugging telemetry and wants to confirm which gateway and which OpenTelemetry collector her terminal was given. She opens the files under `~/.claude` expecting to read both there.

Claude Code does keep a stored copy of the organization's Enterprise Admin Console settings on the developer's computer, in its configuration directory, which is `~/.claude` by default. That copy leaves some things out: it doesn't hold the organization's connection (the provider or gateway that model requests go to), and it doesn't hold the collector's address or headers.

For the collector, Beatriz runs `/status` in Claude Code and reads the **Telemetry** row. For the gateway, she can look in `~/.claude.json`, where Claude Code records the host that the connection sent requests to.